The `applicationToken` that the AWS CLI returns when you request Amazon Bedrock zero data retention (ZDR) access for end customers goes into a link for the admin who can accept Anthropic's terms:

```text
https://portal.anthropic.com/partner-login/aws#applicationToken=<application token>
```

Treat the finished link as a secret when you send it. It works for an hour. Include three more things in your message: the AWS account ID, the Anthropic organization the admin should sign in to, and the instructions for linking the account and accepting the terms.